Allowing `sts:AssumeRole` covers only half of what the service principal needs when scheduled agent runs use your IAM role on Claude Platform on AWS. `sts:SetSourceIdentity` has to be permitted too, and both are granted to `aws-external-anthropic.amazonaws.com`. For Claude Managed Agents scheduled deployments (beta), which start sessions on a cron schedule, these two grants belong in the trust policy of the role set as the agent's `execution_identity`.